A head of privacy suspects that the company's published policy describes how things worked some time ago. Since then his team has saved plenty of assessments and contract reviews, and he would rather not reread them all to find the mismatches.

The policy-monitor skill in the privacy-legal plugin, from Anthropic's claude-for-legal repository, sweeps for this kind of drift:

```
/privacy-legal:policy-monitor
```

It looks across three kinds of saved work: PIAs (privacy impact assessments), reviews of DPAs (data processing agreements), and triage results. In them it finds the places where the privacy policy no longer matches what the company does in practice. When it finds drift, it proposes edits to match reality.

The plugin's setup skill, cold-start-interview, lists this watching for drift as one of the ways the team's practice profile improves with use.